After removing an obsolete type line, the developer of a Go log-analysis agent is left staring at a struct literal with empty braces and wonders how such a value should be built now.

Go SDK v2 (Claude API version `2026-10-21`) turned required one-value `Type` fields into constants that no longer have to be set. A struct that had no field besides that `Type` now comes with a constructor. For the beta always-allow policy it is:

```go
anthropic.NewBetaManagedAgentsAlwaysAllowPolicyParam()
```

The empty braces are valid in one more place. When the struct is a member of a union, which is a type holding one of several variants in fields like `OfAlwaysAllow`, a pointer to the empty struct does the job:

```go
OfAlwaysAllow: &anthropic.BetaManagedAgentsAlwaysAllowPolicyParam{}
```